`workspace_restricted_developer` is the Admin API value for Claude Platform's Workspace Limited Developer role. In the Claude Console, a member with this role cannot open or start sessions, open memory stores, or manage deployments for Claude Managed Agents, and cannot download or delete files on the Files page. The limits apply only to the Console interface and help prevent accidental viewing of session content. They are not a security control: using an API key or `ant auth login`, the member has the same access as a Workspace Developer.